**Giving bare `/loop` your own default instructions**

When Claude Code's built-in maintenance prompt doesn't match the job you repeat, you can swap in your own default. Write the instructions in plain Markdown and save them as `loop.md`, and a bare `/loop` then follows them in place of the built-in routine. The whole file counts as a single prompt, so it can't declare several separately scheduled tasks. Typing a prompt after the command, as in `/loop check the deploy`, makes Claude Code disregard `loop.md` and run the prompt you typed.